# The object types of the beta Claude Tag API

The beta Claude Tag reference, published on platform.claude.com at `/docs/en/api/beta/organization/claude_tag`, defines two families of objects. One family describes Claude Tag settings on Slack channels and Slack workspaces. The other consists of error-detail objects, each carrying an `error_code` string.

Three of the settings types are unions, meaning that a value takes one of several named types. The documentation says of all three that more types can be added.

**Guest policy.** `BetaClaudeTagGuestPolicy` sets what Claude does in a channel while a Slack guest is in it. The policy applies to everyone in that channel, and it changes nothing in a channel without Slack guests. Its types are `BetaClaudeTagGuestPolicyAllow`, `BetaClaudeTagGuestPolicyRestrict` and `BetaClaudeTagGuestPolicyChannelOnly`.

**Reply mode.** `BetaClaudeTagReplyMode` describes how Claude takes part in a Slack channel. Only a channel stores one. It has four types: `BetaClaudeTagReplyModeAutomatic`, `BetaClaudeTagReplyModeMentionOnly`, `BetaClaudeTagReplyModeAlwaysAwake` and `BetaClaudeTagReplyModeThread`.

**Setting source.** `BetaClaudeTagSettingSource` names the settings level that a value comes from. Among its types are `BetaClaudeTagSlackChannelSettingSource`, `BetaClaudeTagSlackWorkspaceSettingSource` and `BetaClaudeTagSlackParentChannelSettingSource`, and three more complete the current list.

Two further objects hold identifiers. `BetaClaudeTagSlackChannelIdentifiers` carries the identifiers that Slack shows for a channel, and `BetaClaudeTagSlackWorkspaceIdentifiers` carries the one that Slack shows for a workspace. These values are Slack's own and are not identifiers of the Claude Tag API. The workspace object has a string field, `workspace_id`, which starts with `T`, as in `T0123ABCD`.